"Don't self-censor workflow problems" is a tip in Claude Academy's workflow improvement planner for Claude.ai. It asks users to be honest and concrete about what is broken. Writing "takes forever" is not helpful. Writing "requires manually copying 200 donor records from Salesforce into Excel, then reformatting each one" gives Claude a specific inefficiency to address. The more candid the account of the pain points, the better the solution.